**Question:** I'm looking at running Claude through Amazon Bedrock and keep hearing that Amazon and Anthropic have some kind of partnership. I assumed the Claude Help Center would explain the details. Does it?

**Answer:** Not in any depth. The two companies do have what Anthropic calls a strategic collaboration, and the Claude Help Center has an article on it, titled "How do I learn more about Amazon and Anthropic's strategic collaboration?" It sits in the Amazon Bedrock collection and is dated March 16, 2026. That article describes none of the arrangement itself. Its only content is a pointer to a press release, so the press release is where to read about the collaboration between Amazon and Anthropic.